An architecture firm's in-house programmer is adding calls to a Windows review tool. When a colleague starts presenting drawings from their screen, the tool should display that presentation, and he does not know which object to use for it.

With the Zoom Video SDK for Windows, the answer arrives inside a callback of `IZoomVideoSDKDelegate`, the SDK's event interface. The Zoom plugin for Claude (anthropics/knowledge-work-plugins) explains that `onUserShareStatusChanged` fires when share status changes, and that its `shareAction` parameter is what the app uses to subscribe to the share.

```cpp
void onUserShareStatusChanged(IZoomVideoSDKShareHelper* helper,
                              IZoomVideoSDKUser* user,
                              IZoomVideoSDKShareAction* shareAction) override {
    // Called when share status changes - use shareAction to subscribe
}
```

Four related callbacks cover the rest. `onShareContentChanged` fires when the share content type changes, `onShareContentSizeChanged` when its size changes, `onFailedToStartShare` when a share fails to start, and `onShareCanvasSubscribeFail` when the share subscription fails.